# Trade-off analysis: where to lower effort in a Claude Fable 5.2 agent

A team runs one agentic coding product on Claude Fable 5.2. It handles quick lookups and hour-long refactors, and the team wants to spend less. Effort, the parameter that controls thinking depth, has five levels: `low`, `medium`, `high` (the API default), `xhigh`, and `max`.

**Easy turns: lower the effort.** Claude Fable 5.2 thinks ahead of nearly every reply at `high` and above. Asking in the prompt for less thinking is no substitute, because in Anthropic's testing such a line failed to stop the thinking at `medium` and above. For simple requests that run slow or cost too much, set a lower effort level on those turns.

**Long tasks: expect a side effect.** On long, multistep work, Claude Fable 5.2 sometimes ends a turn early. It may list what is left, offer to continue, or halt at an ordinary obstacle. These endings are more frequent at `low` and `medium`, so a blanket reduction risks more unfinished refactors.

**Delegation: a separate cost.** Subagents, the helper agents that receive pieces of a task, can make up a large share of a session's cost. Claude Fable 5.2 delegates readily in a coding product whose prompts invite it, and the amount depends on the harness and the tasks.

**The value of a saved output token.** Per million output tokens, Claude Fable 5.2 and Claude Mythos 5.2 charge $40 USD at the standard rate, $20 with batch processing, and $80 with fast mode. Trimming 50,000 output tokens therefore saves $2, $1, or $4. The standard output price on Claude Fable 5.1 and Claude Mythos 5.1 is $50.